The first few tuning rounds on a Claude-powered furniture-assembly helper were easy wins. The developer added missing screw sizes and step orders to its reference text, and the eval score rose each time. Now she writes equally careful additions and the score stays flat.

She is running the `/claude-api hillclimb` loop: analyze failures, apply a change, run the eval again. That loop assumes each failure is caused by the artifact being tuned, here the reference text. The assumption holds while easy content gaps remain. Once they are filled, the remaining failures increasingly come from the grader, the harness that runs the cases, the artifact's structure, or plain variance, and another content round can't move those. After two or three consecutive rounds in which the test score hasn't cleared the noise band, she should pause content edits and spend one round sorting the failures by root cause.